# Pre-launch checklist: memory store capacity and access in Claude Managed Agents

Before agents go live with memory stores, the beta feature that preserves information across Managed Agents sessions, check the plan against these five points.

- [ ] **The team knows the limit.** A single store holds at most 10,000 memories, and the count applies to each store separately.

- [ ] **Both write paths can handle a full store.** Application code that calls `POST /v1/memory_stores/{memory_store_id}/memories` (Python SDK: `client.beta.memory_stores.memories.create()`) fails once the store is full. So does an agent's file write to an unmapped path. Reading and editing existing memories keep working, so a full store can look healthy until something new has to be saved.

- [ ] **Stores are divided by purpose.** Prefer several small stores to a single catch-all: a store for each user, a store for shared domain knowledge and a store for project-specific context. Because the limits are independent, narrow scopes lower the odds that any one store fills up.

- [ ] **Write access goes only to writers.** A session that consults shared reference material and adds nothing has no need for `read_write`. Reserving it for sessions that really add memories makes growth easier to trace.

- [ ] **There is a plan for a store that outgrows its scope.** Attach a fresh store to receive new content, and attach the original as `read_only`. The agent keeps reading from the pair while its writes land in the fresh store alone.

Check the platform too. Sessions on self-hosted environments can't use memory stores on Claude Platform on AWS or on Claude Models on Google Cloud (Anthropic managed). On Amazon Bedrock, the agent reaches a store through memory tools that the service runs, not through a directory mounted in the sandbox.